Marta owns her agency's claude.ai organization. An account team keeps a client contact in their Slack channel as a guest, can't drop him, and wants Claude to answer there and also dig up old briefs from other channels.

She can grant half of that request. In Claude Tag settings, which govern Claude in Slack, a claude.ai organization owner finds **Advanced** → "Allow Claude to work in channels with guests". She can let Claude reply with only the channel's own setup, or with full access.

Either choice brings back replies only. Claude can't search the workspace from a channel that includes guests, even once it is allowed to respond there. For the old briefs, the team has to remove the guest or move the conversation to a guest-free channel, since those two routes restore search as well.